A dashboard developer at an engineering consultancy added a per-team view of Claude usage. Active user counts show up, but the seat and adoption tiles went blank as soon as a team was selected.

Nothing is broken. She is calling the Get Activity Summaries endpoint (`GET /v1/organizations/analytics/summaries`) from the Claude API's beta organization analytics with `filter[]=rbac_group_id:{id}`, which selects an RBAC (role-based access control) group. That filter scopes the whole day series to members of the matching groups and re-aggregates it from member-level activity. Seat and invite fields describe the entire organization, so on scoped rows they are null, as are the adoption rates derived from them.

Her team view should handle those nulls, and org-wide seat, invite and adoption figures should come from an unfiltered request. Both calls need a Claude Enterprise organization and a `read:analytics` key.